**Pattern: one shared client, per-call overrides**

*Library:* Anthropic C# SDK, the .NET client for the Claude API.

*Situation.* A web application holds one `AnthropicClient`. Most features are content with its settings, but an autocomplete-style feature wants a 42-second limit on its own calls.

*Forces.* Other features must keep their current behavior, and the team would like the special calls to run on the connections the application already has.

*Solution.* Configure the shared client once, through an object initializer, environment variables, or both. At the call that differs, insert `WithOptions`:

```csharp
using System;
using Anthropic;
using Anthropic.Models.Messages;

AnthropicClient client = new() { ApiKey = "my-anthropic-api-key" };

MessageCreateParams parameters = new()
{
    MaxTokens = 1024,
    Messages = [new UserMessageParam { Content = "Suggest a title for my trip notes" }],
    Model = Model.ClaudeOpus5_6,
};

var message = await client
    .WithOptions(options => options with { Timeout = TimeSpan.FromSeconds(42) })
    .Messages.Create(parameters);

Console.WriteLine(message);
```

The lambda receives the current options and returns modified ones. A C# `with` expression is a convenient way to build them, and it can list several properties at once, such as `BaseUrl = "https://example.com"` next to `Timeout`.

*Consequences.*

- The modified configuration is temporary, and `client` itself is unaffected, so features that call it directly see no change.
- Connection and thread pools are reused from the original.
- `WithOptions` can be called on any service as well as on any client, and a service it is called on also keeps its original configuration.